**Briefing: the Arcjet plugin's connector and security-analyst**

*Subject.* Arcjet, a plugin that appears in the Claude marketplace.

*How Arcjet describes itself.* In the words of its listing, Arcjet is a runtime security platform "that ships in your AI code." What it offers, again by the listing's account, is "Real-time security building blocks you call inside your app, before an action happens." Two points sit in that description: the building blocks are called from within the application, and the call precedes the action.

*What the plugin contains.* The package includes skills, an Arcjet connector and a component named security-analyst. The connector's destination is api.arcjet.com.

*What security-analyst does.* The listing presents it as an Arcjet security analyst with four duties:

- It monitors traffic.
- It investigates threats.
- It manages remote rules.
- It provides security recommendations.

*What security-analyst works with.* It carries out these duties using the Arcjet MCP server, where MCP stands for Model Context Protocol. The Arcjet CLI, a command-line interface, is used along with that server.

*How the parts differ.* The plugin's skills are described in terms of adding or integrating protection into code. The security-analyst component is described in terms of observing traffic, looking into threats, handling remote rules and advising.